**Six tools for retail accounts and purchase history**

Six tools make up the set that Claude gets for working with a shopper's retail accounts through Subtotal. Two of the names begin with "list": `list_accounts` and `list_retailers`. Two begin with "disconnect": `disconnect_account` and `disconnect_brand_access`. The remaining pair is `get_purchases` and `link_retailer_account`. All six are named in the Claude marketplace listing of the Subtotal: For Shoppers plugin.